If you run the installs of a Claude Enterprise MCP tunnel and need a new credential, it reaches you through your secrets manager from an Owner or Primary Owner. That person sees the value a single time after creating it and gives it a name of its own by including the date. The place where they create it is **Connect tokens**, on the tunnel's page under **Organization settings > Tunnels** in claude.ai, at https://claude.ai/admin-settings/tunnels.